Linked billing (beta, Claude API) suits a particular kind of product: one where most users are Claude Platform customers who already have a Claude organization of their own, which can then pay for their usage in the product. The developer has a prerequisite as well. Its organization must pay Anthropic directly, and either prepaid credits or invoiced billing satisfies that.